Choosing between vacation spots usually means hours of browsing websites, jotting down notes and arranging the findings, often in several different tools. All of those steps can happen in a single chat with the Claude app, which looks up each candidate destination and hands back a spreadsheet that compares them. The traveler's part is to describe the places being weighed and, where the chat bar shows a Web Search toggle, to switch it on before asking.